The README of PR Review Toolkit, a pull request review plugin in Anthropic's `claude-plugins-official` repository, gives five tips for using its agents. Be specific by targeting particular agents for a focused review. Use them proactively, before creating a PR and not after. Address critical issues first, since the agents prioritize their findings. Iterate by running them again after fixes to verify. The fifth tip is a warning: don't over-use the agents, and focus on changed code rather than the entire codebase.